**Exercise set: few-shot examples and labels for a Claude ticket classifier**

These exercises use Anthropic's example ticket routing prompt for Claude, which permits three intent labels: `Support, Feedback, Complaint`, `Order Tracking`, and `Refund/Exchange`.

**Exercise 1.** A few-shot example is a sample input shown inside the prompt together with the output expected for it. Write the expected output for a `<request>` from a customer who praises a fiber internet installer and asks where to send a positive review.

*Answer.* Anthropic's prompt pairs that request with:

```
<summary>The user seeks information in order to leave positive feedback.</summary>
<intent>Support, Feedback, Complaint</intent>
```

Pairs of this kind show Claude the output format and make classifications more accurate and more consistent.

**Exercise 2.** A draft example concerns a customer who mentions slow shipping and then asks to swap a jacket for another size. The draft lists both `Order Tracking` and `Refund/Exchange`. What is wrong?

*Answer.* The prompt states that "A request may have ONLY ONE applicable intent", namely the most applicable one. The customer's request is a swap, so the example should carry `Refund/Exchange` alone.

**Exercise 3.** Why not write the summary and label as one untagged sentence?

*Answer.* Separate XML tags let the application extract each part with its own regular expression. The routing code can then read only the intent when deciding who receives the ticket.

**Exercise 4.** You have no prompt yet. How can Claude help you start?

*Answer.* Run the metaprompt recipe from the Claude Cookbook, found at `misc/metaprompt.ipynb` in the `anthropics/claude-cookbooks` repository. It has Claude write a first draft.